**Q: If I rerun a cell in one of the Claude Skills Cookbook notebooks, does the file I downloaded earlier get replaced? I suspect it does.**

Your suspicion is correct. The Claude Skills Cookbook says that files are overwritten by default, so rerunning cells will replace existing files. The notebook tells you when this happens: you will see `[overwritten]` in the output.

All of the cookbook's notebooks include helper functions for file download, which fetch the Excel, PowerPoint, PDF and other documents that Skills generate. Because replacement is the default, a spreadsheet or slide deck from an earlier run that you want to keep needs to be copied or renamed before you run the same cell again.